**How to start a SOX test with the sox-testing skill**

These steps cover the sox-testing skill from the Finance & Accounting plugin in Anthropic's anthropics/knowledge-work-plugins repository, which supports SOX 404 testing of internal controls over financial reporting.

**1. Choose a control area.** The first argument accepts these values:

- `revenue-recognition`: revenue cycle controls (order-to-cash)
- `procure-to-pay` or `p2p`: procurement and AP controls
- `payroll`: payroll processing and compensation controls
- `financial-close`: period-end close and reporting controls
- `treasury`: cash management and treasury controls
- `fixed-assets`: capital asset lifecycle controls
- `inventory`: inventory valuation and management controls
- `itgc`: IT general controls (access, change management, operations)
- `entity-level`: entity-level and monitoring controls
- `journal-entries`: journal entry processing controls

Any specific control ID or name also works.

**2. Add the testing period.** The skill's SKILL.md shows the usage as `/sox <control-area> <period>`, with the argument hint `<control area> [period]`. Periods look like `2024-Q4`, `2024` or `2024-H2`. For example:

```
/sox p2p 2024-Q4
```

**3. Read the control matrix.** The skill instructs Claude to identify the key controls for the area and lay them out in a table. Its columns hold the control number, description, type, frequency (daily, weekly, monthly, quarterly or annual), key/non-key status, risk (high, medium or low) and assertion.

**4. Check the type column.** An automated control is enforced by the system with no manual intervention. A manual control is carried out by personnel who apply judgment. An IT-dependent manual control is a manual control that relies on system-generated data.

The output is not audit or legal advice, and qualified financial professionals should review it before use in audit documentation.